To confirm that admin credentials reach Claude Platform's Workload Identity Federation endpoints, print the ID and name of the organization's service accounts, the non-human identities that federated tokens act as. No token appears in the Python code. In a terminal it comes from the `ANTHROPIC_AUTH_TOKEN` environment variable and must carry the `org:admin` scope; in automation the SDK exchanges the workload's identity token itself. A set `ANTHROPIC_API_KEY` takes priority over either, so unset it. The method that does the work is `client.organization.service_accounts.list()`:

```python
import anthropic

client = anthropic.Anthropic()

service_accounts = client.organization.service_accounts.list()

for service_account in service_accounts:
    print(f"{service_account.id}: {service_account.name}")
```